**Q: All our Windows laptops have PowerShell 7. That's what runs my `.ps1` status line script for Claude Desktop, correct?**

No. On Windows, Claude Desktop on third-party (3P) runs a `.ps1` status line script in Windows PowerShell, not PowerShell 7, so write and test the script for Windows PowerShell. The status line is the single line of your organization's text above the message box in the Claude and Code tabs, and the script's first non-empty line of output supplies it.

The feature needs Claude Desktop 4.4212.0 or later. Install the script under `Program Files` or `Program Files (x86)` on the drive where Windows is installed, then give its full path in the `sessionStatusLine` key, doubling each backslash:

```json
{ "sessionStatusLine": { "command": "C:\\Program Files\\Example\\status-line.ps1" } }
```

An `.exe`, `.cmd`, or `.bat` file is also accepted on Windows.